A customer success manager has a company's Salesforce record ID and wants the list of people who work there. The colleague scripting it for her doesn't want to write a query for something this small. The Salesforce REST API can follow a link between records directly, with no SOQL (Salesforce's query language) involved. The salesforce-api skill in Anthropic's claude-tag-plugins repository documents it as:

```
GET /sobjects/{type}/{id}/{relationshipName}
```

This traverses a relationship and returns either the child records or the parent record, depending on the relationship named. For an account's contacts, the request looks like `GET /sobjects/Account/{id}/Contacts`. The last segment is the relationship name, which for children is usually the plural and is not the object name. If the colleague isn't sure of it, `GET /sobjects/{type}/describe` lists it under `childRelationships[].relationshipName` for the parent object.